After a restart, a Python museum-catalog agent gets its request rejected by the Claude API. The saved conversation shows one curator question followed by three assistant turns in a row, each asking to run a lookup tool, with nothing in between.

The developer mirrored only half of the exchange from the Anthropic SDK's beta tool runner (`client.beta.messages.tool_runner(...)` with `stream=True`). An assistant turn that stops with `tool_use` has a partner: a user turn carrying the `tool_result`. The API rejects a history that lacks the tool-result half of a continued turn.

To fix it, append `stream.get_final_message()` as the assistant turn, check its `stop_reason`, and, when that is `tool_use` or `pause_turn`, append the value of `runner.generate_tool_call_response()` if it is not `None`. A paused turn has no tool result to add. On other stop reasons, skip that call and stop, because it executes the tools.